**The 15-second limit on confirming a model switch**

Claude Code allows 15 seconds for the API endpoint to answer the request that confirms a model ID when the switch comes from an app like the Desktop app or from the Agent SDK's `setModel()` method. Without an answer in that time, the session stays on the model it had. Repeating the switch is the first step, and repeated failures call for checking Claude Code's connection to the endpoint. The timeout is reported as:

```text
Couldn't confirm model "claude-sonnet-5" with the API, so the model was not changed. Try again, or run /model to see available models.
```